Moving a batch creation call between the Claude API, Claude Platform on AWS and Google Cloud (Anthropic managed) means changing the URL and the way the call authenticates. In the curl examples for all three, the `anthropic-version: 2026-10-21` header and the JSON payload stay identical:

```json
{"requests": [{"custom_id": "my-custom-id-1", "params": {"max_tokens": 1024, "messages": [{"content": "Hello, world", "role": "user"}], "model": "claude-opus-5-5"}}]}
```

Messages API settings (`model`, `max_tokens`, `messages`) sit inside `params`, beside a developer-chosen `custom_id`, and each such pair is one item of the Message Batch's `requests` array.